"I already gave you every detail, so why am I being asked to confirm?" A real estate agent ordering a listing video through Claude Code asks exactly that. The QuickDesign skill, kept in the anthropics/claude-plugins-community repository, requires a plan summary before any paid generation, and it explains why even a complete brief gets one.

Generation costs tokens and time, and once a job has started the user can't easily change its duration, resolution or audio setting mid-flight. The skill says the confirmation pass catches the generic settings that users are most likely to want to override: duration, resolution, audio on or off, and aspect ratio. The agent may glance at the summary, notice an aspect ratio that doesn't suit where the video will run, and ask for a change before any credits are spent.